**Self-test: effort on Claude Fable 5.1**

Try each question before reading its answer.

**1. Name the effort levels of Claude Fable 5.1 and the default.**
There are five: `low`, `medium`, `high`, `xhigh`, and `max`. The default is `high`. Effort is the primary control over the balance among intelligence, latency, and cost.

**2. Your job is slower and more expensive than the task warrants. How do you pick a level?**
Take `high` as the starting point and test the other four against your own evals.

**3. You ran that comparison on Claude Fable 5. Can you reuse the winner?**
Not without testing again. A level's name doesn't correspond to the same amount of thinking across models, so the sweep has to be re-run on Claude Fable 5.1. Your prompts are a different matter: those written for Claude Fable 5 should perform well without changes.

**4. Which level gives results close to Claude Fable 5 for less money?**
The answer is `medium`, where results roughly match Claude Fable 5 at lower cost. Stepping down to `medium` or `low` is justified where your evals show that quality holds.

**5. Where are the capability gains over Claude Fable 5 largest?**
They are largest at the higher settings, although they appear across the effort levels.

**6. A colleague plans to use a smaller model at a higher effort level. What belongs in the comparison?**
Claude Fable 5.1 at `low` belongs in it. At that level it is often competitive with Claude Opus and Claude Sonnet models on cost per task while scoring higher. The caveat is that at `low` it calls search and retrieval tools less often, so it may answer from memory instead of searching.